**What happens if I leave Safety Case and Transcript storage unset?**

*We're setting up Enterprise Frontier Safeguards in the Claude Console and aren't ready to decide on this second storage option. Must we choose now, and what do we lose by waiting?*

You can wait. For a workspace with Enterprise Frontier Safeguards (EFS, in beta on Claude Platform), **Safety Case and Transcript storage** is optional, and you can select your bucket there during setup or afterward. The setting determines where Anthropic delivers Transcripts and Safety Cases, which your team is able to read.

Waiting has a consequence. While the value remains **Not copied to your storage**, Safety Cases reach your team only if your organization has access to the Safety Cases API. Since EFS makes your organization responsible for reviewing Safety Cases, check that access before leaving the setting as is.